A florist network's order-routing agents are busiest before noon, and the developer hopes to swap back to the earlier version quietly with orders still flowing in. He also runs a couple of worker processes that he launched by hand.

A redeploy of the old release of self-hosted Claude Managed Agents involves an outage, on Kubernetes and on Docker Compose alike, so a quiet afternoon slot suits it better. The shutdown starts outside the deployment. First, he stops the clients that send requests and lets running sessions finish if they can. Next, he stops the workers that he started himself. The platform-specific steps with `kubectl` and Helm, or with `docker compose`, come afterward. If the old release is 0.16.x or earlier, he also copies needed files at this point, because sessions can lose them when it starts.